Ken, a hobbyist making a video room for his chess club, has his headers resolving in Visual Studio. Now he needs to tell the build which compiled libraries to join into the program and where they are kept.

The Zoom plugin's Build Errors Guide, in Anthropic's knowledge-work-plugins repository, gives two linker settings for the Zoom Video SDK for Windows. The search folders go under Linker → General → Additional Library Directories:

```
$(SolutionDir)SDK\lib
C:\vcpkg\packages\jsoncpp_x64-windows\lib
```

The library files go under Linker → Input → Additional Dependencies:

```
sdk.lib
jsoncpp.lib
```

Each setting has one entry for the SDK and one for jsoncpp, the JSON library that the guide installs with vcpkg. Leaving the SDK library unlinked produces error LNK2019, an unresolved external symbol `CreateZoomVideoSDKObj`.